An IT administrator named Odile wants the organization's value for a Claude Code setting to work as an upper limit: engineers may choose something lower, but not something higher. So far she has sent reminders in chat and hoped that people follow them.

A managed mod can enforce it. Mods are add-ons that react to Claude Code events through hooks, and version 2.1.304 (October 19, 2026) changed their `settings.read` hooks to receive each settings layer and to rewrite the merged settings. Seeing the layers separately lets a managed mod find the organization's value and hold the merged result to it, which makes that setting a ceiling. This includes `cleanupPeriodDays`, the setting that the retention sweep uses. Odile's mod would read the organization's `cleanupPeriodDays` in its `settings.read` hook and lower the merged value whenever it exceeds that figure.